**Entra ID fields for Claude Desktop 3P**

An Entra ID tenant and client identify the sign-in for one inference provider in the Anthropic-hosted Enterprise Admin Console. The administrator enters them as **Entra ID tenant ID** and **Entra ID client ID**, may also set **Entra ID sign-in flow**, and selects **Interactive sign-in** as the credential kind. This is the recommended way for Claude Desktop users to authenticate to Microsoft Foundry.